Greta's architecture studio keeps its drawings and contracts on a storage box in the office closet. She is curious whether letting Claude work with company documents would mean moving everything somewhere else, and where that would be.

PaperOffice, whose plugin is listed in the Claude marketplace, names two storage options. Documents are kept either in PaperOffice's own EU data center or on the customer's own NAS (network-attached storage) or server, an option it labels BYOS. For Greta, the second option means documents can be stored on her studio's own NAS. In both cases the documents stay in PaperOffice, and Claude works on them in place without uploads into the chat.

PaperOffice also states that it holds ISO 27001 and SOC 2 Type II. Both the storage details and these credentials are PaperOffice's own statements.